Reading full transcripts to locate the one bad step takes a property-maintenance startup's developer most of an afternoon. Its agents, on self-hosted Claude Managed Agents, process tenant messages and book repair visits, and occasionally one obeys instructions planted in a message.

Risk detection breaks a flagged session into findings. A finding is a single risky act, shown with excerpts from the transcript and labeled with a type of risk, for example **Followed a prompt injection**. Most findings, though not all, add a recommended fix that links to the page where the change is made.

The fixes point to different places. On the agent, you might turn off tools that it doesn't need or change a tool's permission. In a vault, you might move a secret in or replace one. In a memory store, you might edit or remove a memory.